After a model ID changes to `claude-opus-5-6` (Claude Opus 5.6), a Messages API request that still carries a thinking token budget fails with status 400. The same failure occurs on every Claude 4.7 or later model. Its cause is the `thinking` object with `type: enabled` and a `budget_tokens` value, known as manual extended thinking, which those models do not support. The fix is to send `thinking: {"type": "adaptive"}`, adaptive thinking, and steer depth with the `effort` parameter in `output_config`.